The `zoom-general` skill of the partner-built Zoom plugin (anthropics/knowledge-work-plugins) lists four use-case guides for transcription and live data. "Scribe Transcription Pipeline" uses AI Services Scribe for on-demand file transcription and batch archive processing. "Real-Time Media Streams" consumes live media/transcript streams via RTMS. "Transcription Bot (Linux)" runs Linux meeting bots for live transcription workloads. "Meeting Bots" builds bots for meeting join, capture, and real-time analysis.